Forty laundromats each have a back-office box that calls the Claude Messages API to answer customer texts. The developer wants the key to work only from those sites and dreads filling in a form forty times.

IP allowlisting, a beta feature that denies covered requests from unlisted addresses, takes several values in one step. On the Claude Console's Security page, click **Add entry** (the claude.ai equivalent is **Add IP range**), type or paste the addresses and ranges with commas between them, and press Enter:

```
203.0.113.5, 203.0.113.0/24, 2001:db8::/32
```

Then click **Save** and confirm. The whole list holds up to 1,000 entries, so forty sites fit easily. A single address and a CIDR range, which is a block of addresses written with a prefix length, each count as one entry.